How big should the machine be? A team building a code migration tool asks this after watching its agent split a large repository among more than a hundred helper agents working in parallel, day after day. The team hosts Claude Managed Agents itself and has been guessing at CPU and memory.

The parallel helpers come from dynamic workflows, a beta feature in which an agent writes a script that starts many agents and merges what they return. With `scheduler.max_concurrent_turns` left at its default, each self-hosted server runs as many as 128 workflow agents at once.

Because the migration runs often approach that number, the team should give each server 4 vCPUs and 8 GiB of memory. If it uses the Files API, it adds 1 GiB. On Kubernetes, the values go under `server.resources` in the server values file. On Docker Compose, the team sizes the host.